`slack_read_thread` is the tool Claude is told to call in step 3 of the `find-discussions` command, part of the partner-built Slack plugin in Anthropic's knowledge-work-plugins repository. After searching Slack for messages on a topic, Claude applies it to the most relevant results to fetch the full thread conversations. The stated reason is to capture the complete context of each discussion.